For Thursday's after-school coding club, a teacher needs a handout that shows teenagers how a chatbot "remembers" what was said. She wants one short Python example with a greeting, a reply and a follow-up question.

A multi-turn request to the Claude Messages API shows the idea directly. The API is stateless by default, so the memory is the `messages` list itself: prior turns appear in order, each with a `role` and `content`, and the newest question comes last.

```python
message = anthropic.Anthropic().messages.create(
    model="claude-opus-5-6",
    max_tokens=1024,
    messages=[
        {"role": "user", "content": "Hello, Claude"},
        {"role": "assistant", "content": "Hello!"},
        {"role": "user", "content": "Can you describe LLMs to me?"},
    ],
)
print(message)
```

This Python SDK call sends all three turns to `claude-opus-5-6` at once. The `"Hello!"` turn is typed by hand here, which the API allows. In a live chat, the previous response's `content` goes in that position unchanged.